**Prototype runs on the Claude API, production is Microsoft Foundry. Reinstall anything?**

*We did `pip install anthropic` months ago for a demo. Now the company wants Claude through Microsoft Foundry, and I'm bracing for another round of dependency installs like our Bedrock team went through.*

Foundry support ships in the base `anthropic` package, so there is no extra to add. Change the import to the Foundry client class:

```python
from anthropic import AnthropicFoundry
```

Among the six platform clients in the Anthropic Python SDK, `AnthropicFoundry` is the single one with no extra dependencies. Your Bedrock colleagues needed `pip install "anthropic[bedrock]"`, and the two Google Cloud offerings and Claude Platform on AWS each have their own extra too (`vertex`, `google_cloud` and `aws`).